**Q: This company clears our Anthropic-approved EFS criteria easily, but we have no direct agreement with them. Enough to mark them without looking at the list?**

No. To mark a customer as eligible for Enterprise Frontier Safeguards (EFS) on Claude Platform without Anthropic's eligibility list, two conditions must both hold:

- The customer meets your platform's eligibility criteria, and Anthropic approved those criteria in writing.
- The customer has a direct agreement with your platform.

Your company satisfies the first condition and misses the second, so the route that skips the list isn't open for them. For a customer you do mark, Anthropic accepts your mark in place of its own verification.